Once a couple locks their seating chart, a wedding-planning assistant deletes its `optimize_seating` tool from the request so that Claude can't reshuffle the tables. The next request fails with a 400 error, although the optimization finished long ago.

The call had been answered through async tools on the Messages API: first a `tool_result` with `status: "running"`, then the outcome in a later `tool_result`. A tool used this way must keep its definition in every later request of that conversation, even after the call has ended.

The fix has two parts. The definition goes back into `tools` and stays there. The application then withdraws the custom tool with a `tool_removal` block, which belongs to mid-conversation tool changes, a feature in beta. On a model without that feature, the application answers further calls with a `failed` result saying that the tool is no longer available.